A commercial counsel keeps receiving contract reviews that end with a vague note to look at what the vendor's own suppliers agreed to. Nobody ever follows up, and he wants a review that finishes the work.

The `vendor-ai-review` skill in Anthropic's claude-for-legal repository rejects merely flagging "check upstream terms." It says that "Escalate and check upstream" is where compliance dies. It tells Claude to run a flow-down test, which checks whether a vendor's commitments bind its suppliers, on each flagged stacked-vendor term, especially training-on-data, data retention, subprocessor changes and liability. The test has four steps:

1. Search the contract for flow-down language.
2. If it is present, quote it and verify it.
3. If it is absent, produce a specific redline requiring it.
4. Flag the gap with a severity.

The counsel receives the test result and draft language to review.